**My script checks the first page of workspaces, sees no match, and deletes the Claude Platform user profile. Why does that sometimes get refused?**

The blocking workspace may be on a later page. Each workspace shows its attached user profile in the `user_profile_id` field, and an attached workspace that isn't archived makes the delete return `400`. List workspaces through the Admin API, which needs admin access, and read every page while matching the `uprof_` ID. On Claude Platform on AWS, repeat the listing in each AWS account and region that you use.

One detail for later runs: after the delete, each archived workspace still shows the deleted ID in `user_profile_id`, and you can't clear it.